One helper function was supposed to walk through every long list that a university IT analyst pulls from Zoom's REST API. It works on the first endpoint he tries, yet on another it never gets past the first batch of results.

The likely thing to check is pagination, the way an API splits a long list across several responses. According to `common-issues.md`, the REST API troubleshooting guide in the Zoom plugin in Anthropic's knowledge-work-plugins repository, Zoom endpoints do not all paginate alike. Some endpoints use `next_page_token`. Others use `page_number` together with `page_size`.

A helper that only knows one of these styles therefore cannot be assumed to fit every endpoint. The analyst should find out which style each endpoint uses and have his code handle both `next_page_token` and the `page_number` plus `page_size` pair.